An engineer at a travel-booking software company registers an encryption key with Anthropic, leaves for lunch, and returns to check the storage settings. The same terminal now gets a 401 error.

The company serves Claude to travel agencies from Google Cloud and is setting up Enterprise Frontier Safeguards (EFS), the beta feature (Preview on Google Cloud) that stores retained prompts and responses in the platform's own bucket. The storage setup calls the Admin API with an access token obtained after `ant auth login --profile admin --admin`. That token is short-lived. When an Admin API call returns 401 during this setup, the fix is to run the `export` command again and then retry the call:

```bash
export ANTHROPIC_AUTH_TOKEN=$(ant auth print-credentials \
  --profile admin --access-token)
```

A Console Admin API key is no substitute for the token here, because it can't save buckets or keys.